The **Tunnels** page under **Organization settings** in claude.ai (https://claude.ai/admin-settings/tunnels) is the starting point for a new Claude Enterprise MCP tunnel. Once the organization has access to MCP tunnels, an Owner or Primary Owner clicks **Create tunnel** and enters a name, which can't be changed later. Two values are then copied for the engineer: the **Tunnel ID**, which starts with `tnl_`, and the **Domain**, which looks like `abc123.tunnel.anthropic.com`.